W3C trace context, carried in the `traceparent` request header, is what links Claude API spans to an application's OpenTelemetry traces. Without it, API spans form traces of their own, which is the default. With it, they nest under the application's spans. The header's sampled flag matters too: when the flag is off, the API emits neither the span for that request nor any span beneath it.